**We'd rather write our production worker with the SDK than use the `ant` CLI. Anything extra to watch for on a self-hosted Claude Managed Agents server?**

Two things, on top of the rules for all production workers (one container per session, the work item's secret instead of the environment key, and a server address that the container can reach).

1. **Use the latest SDK version.** Its worker waits for approval on tool calls that need it and never runs a call that a policy denies. Workers on earlier versions run every call on arrival.
2. **Don't take the "Run the SDK worker inside the sandbox" samples as they are.** They read the environment key, which the server accepts for every session in the environment and which a session's container must not be given.